**Does my coworker need a Claude account to read a chat I share with a public link?**

My coworker doesn't use Claude at all, but I want her to see a conversation I had with it, and maybe ask it a follow-up from where I left off.

She won't need an account. When you share a Claude chat with a public link (available on Free, Pro, Max, and Ultra plans), anyone holding that link can open it and read a snapshot of the conversation without signing in. The follow-up won't work, though. A public link is view only, so the people who open it can read the chat but have no way to continue it.